**So at Airtree, Claude Cowork output can go straight into an investment decision or get published without anyone checking it?**

No. Airtree's internal rule is that all content generated by Claude Cowork must be verified and reviewed by a human before it is used for decision-making or published. Partner Jackie Vullinghs explained that the venture capital firm needs to be deliberate and transparent about how AI is used in its workflows, especially when sensitive information is involved. Key to this, Vullinghs said, is making sure that the people whose information Airtree holds know "there's always a human in the loop when it counts."